**Q: I make a text adventure on the Claude API. The game rules are fixed, and each playthrough has its own character sheet. It felt natural to lead with the character. Bad idea for caching?**

Reverse it. Content that never changes, like your rules, belongs early in the prompt, before any `cache_control` breakpoint. That part is the global prefix, shared by all requests. Content that changes per session, like a character sheet that holds for one playthrough, comes after the global prefix and is cached per session.

Claude prompt caching is a prefix match on exact bytes. With the sheet first, two playthroughs differ near the start, which invalidates everything after that point, rules included. With the rules first, playthroughs share an identical prefix. Breakpoints then go at the stability boundaries, such as where the rules end.